**Q: I'd like to change effort and add "focus on the failing test" at the same spot, as two adjacent system messages. The effort one can go anywhere, so no constraints?**

The exemption ends once they're adjacent. On the Claude API, an effort-only message (`role: "system"`, `content: []`, plus `output_config`; beta `mid-conversation-output-config-2026-07-01`) is accepted anywhere in `messages` when it stands alone. Beside a system message that has content, both must follow the placement rules for mid-conversation system messages: follow a user message (or an assistant message ending in server-tool use), be last or followed by an assistant turn, and never be `messages[0]`.

Even when the effort message is alone, append it after everything you've already sent and keep it in that position on later requests.